**Our team reaches Claude through Google Cloud (the Anthropic managed option). How do I get a file's metadata there, and where does the workspace go?**

On Google Cloud, Anthropic managed, both the project and the workspace ID are part of the URL. The Get File Metadata call (from the beta files API reference) is:

```bash
curl https://claude.googleapis.com/v1/projects/$ANTHROPIC_GOOGLE_CLOUD_PROJECT/locations/global/workspaces/$ANTHROPIC_GOOGLE_CLOUD_WORKSPACE_ID/invoke/v1/files/$FILE_ID \
    -H 'anthropic-version: 2026-10-21' \
    -H "Authorization: Bearer $(gcloud auth application-default print-access-token)"
```

The host is `claude.googleapis.com`, the location segment is `global`, and the usual `/v1/files/{file_id}` path follows `invoke`. For authentication, the Bearer value is a Google access token, which `gcloud auth application-default print-access-token` prints inline when the command runs.